Retrieval Augmented Generation (RAG) works in two stages. During a preprocessing step, the document is broken into smaller pieces called chunks. Then, for each question a user asks, the application finds the chunks relevant to that question and includes only those in the prompt to Claude. A financial report, for example, might be split into chunks such as "Auditor's Report", "Key Performance Indicators" and "Market Data".